**How to prepare a Linux machine for Anthropic Sandbox Runtime**

Anthropic Sandbox Runtime (`srt`) needs no additional dependencies on macOS, where it uses `sandbox-exec` with custom profiles, or on Windows, where alpha support relies on a bundled `srt-win.exe` helper. Linux is the platform that needs extra packages, because there `srt` uses `bubblewrap` (the `bwrap` command) for containerization.

**Step 1. Install three packages.** `bubblewrap` is the container runtime, `socat` relays sockets for proxy bridging, and `ripgrep` is the fast search tool used to detect deny paths. On Ubuntu or Debian:

```bash
apt-get install bubblewrap
apt-get install socat
apt-get install ripgrep
```

Fedora uses `dnf install` and Arch uses `pacman -S` with the same package names.

**Step 2. Check the bubblewrap version** with `bwrap --version`. Versions from 0.4.0 on are supported. One case needs 0.5.0 or newer: a `denyRead` entry or credential mask whose path is a fifo, a socket, a device node or anything else that is not a regular file. An older bubblewrap creates a file at the destination where a newer one binds over what exists, and that attempt fails on a read-only mount and blocks on a fifo.

**Step 3. On Ubuntu 24.04 and later, deal with the user namespace restriction.** These releases turn on `kernel.apparmor_restrict_unprivileged_userns` by default. The setting permits `unshare(CLONE_NEWUSER)` but removes capabilities from the namespace it creates, and both bubblewrap and the seccomp isolation layer need user namespaces that carry capabilities. Either switch the restriction off:

```bash
sudo sysctl -w kernel.apparmor_restrict_unprivileged_userns=0
```

or add an AppArmor profile that grants `userns` to the relevant binaries.